Raj, a systems administrator, connected his whole home folder to a Cowork session and asked Claude to tidy up the host entries under `~/.ssh`. Claude couldn't read that folder, so he tried adding it to the session separately, which didn't work either.

Cowork treats certain folders as protected. It can't read or change them, even when they are inside a folder connected to the session. `~/.ssh` is one example, and some folders that other apps start programs from are others. A protected folder can't be added to a session, so connecting it directly fails just as connecting its parent does.

Raj needs to make that edit outside Cowork.